**Message order after Claude asks for tools**

Continuing a conversation after Claude has requested tools takes two additions to the history, in a fixed order. Claude's own turn goes in first, complete and unfiltered, and the outputs of the tools follow in a user message. With the Claude Messages API in Python, the first step passes the `content` of the response object straight through under the `assistant` role:

```python
MESSAGES.append({"role": "assistant", "content": response.content})
```

`MESSAGES` is the list sent as `messages` on each request. The user message holding the `tool_result` blocks, which report what each tool returned, is appended after this line has run.